Every request from a meeting-notes summarizer started failing with a 400 error after a teammate added a beta header to a shared helper function. The header was meant to show status lines while Claude reasons. The Claude organization that the app runs under is HIPAA-enabled.

The header is `thinking-display-titles-2026-12-01`, which turns on thinking titles, a beta Messages API feature that streams short notes on what Claude is working on. Titles are not HIPAA eligible. In a HIPAA-enabled organization, any request that sends this header is rejected with a 400 error, so the header itself is the trigger. The repair has two parts: take the header out of the shared helper, and set `thinking.display` to something other than `"titles"`. Removing only the header isn't enough, because `"titles"` without the beta also returns a 400 error.